**The three services of the MCP Tunnels Compose file**

MCP Tunnels (private beta) connects Claude to MCP servers in a private network. Its reference `docker-compose.yaml` for single-host or VM deployments defines one provisioning service and two long-running ones.

The `setup` service performs one-time provisioning. It belongs to `profiles: ["setup"]` and is started with `docker compose run --rm setup`. Its image is `us-docker.pkg.dev/anthropic-public-registry/images/mcp-gateway`, its entrypoint is `/setup`, and its command is `init --api-url=https://api.anthropic.com --output=dir:/data --token-version=1`. The Tunnels API token arrives as `API_TOKEN`, and `./tunnel-data` is mounted at `/data`.

Cloudflare's tunnel agent runs as the `cloudflared` service, from the `cloudflare/cloudflared` image, whose digest can be verified on Docker Hub. It executes `tunnel --no-autoupdate --config /etc/cloudflared/config.yaml run`, receives `TUNNEL_TOKEN` from the environment, and mounts `./config/cloudflared-config.yaml` read-only at `/etc/cloudflared/config.yaml`.

Routing to your MCP servers is handled by the `mcp-gateway` service. It shares its image with `setup` and has two read-only mounts:

```yaml
volumes:
  - ./config/mcp-gateway.yaml:/etc/mcp-gateway/config.yaml:ro
  - ./tunnel-data:/data:ro
```

All three services pin their images by SHA256 digest and carry the same hardening block:

```yaml
user: "65532:65532"
read_only: true
security_opt:
  - no-new-privileges:true
cap_drop:
  - ALL
```

Together these lines give non-root execution, a read-only filesystem, no privilege escalation and no Linux capabilities. Only `cloudflared` and `mcp-gateway` add `restart: unless-stopped`. The file is a reference deployment, and adapting it to your organization's security requirements is your responsibility.